**Output rules of `ncr-writeup`**

The `ncr-writeup` skill in Claude for Manufacturing, which writes nonconformance reports, requires every document it produces to be printed in full in the reply. Its reasoning is that a document only on disk has been neither seen nor checked. Saving an extra copy is allowed as Word or Excel, never `.txt`. A record handed to another skill is saved and summarised instead of being pasted as raw YAML, and the name on an approval is asked for, never taken from the account.